# Following one request out of a Managed Agents sandbox and back

An agent in Claude Managed Agents calls the Notion API with a key that is vaulted as an `environment_variable` credential. This credential type is unavailable with self-hosted sandboxes, so the session uses Anthropic-managed egress. The request passes through four stages.

**Stage 1: inside the sandbox.** The client reads `NOTION_API_KEY` and finds an opaque placeholder, because the real value is only inserted at egress. Some clients inspect a key's format before they send anything. A CLI that insists on an `sk-` prefix, for instance, looks at the placeholder and may fail at startup. When a client refuses the credential with no network call made, this local check is the cause.

**Stage 2: two network layers.** The environment decides whether the sandbox can reach `api.notion.com` at all: its networking must be `unrestricted`, or the host must appear in the environment's `allowed_hosts`. The credential's own `networking.allowed_hosts` decides something narrower, namely which requests use the secret. The secret-substituted request fails if the domain is absent from either layer.

**Stage 3: substitution.** The credential's `injection_location` says whether the header, the body or both receive the key. With the setting below, a placeholder in a header becomes the real key:

```json
{ "header": true, "body": false }
```

A placeholder in the body is neither swapped nor deleted, so Notion would receive the opaque string as written.

**Stage 4: the response.** Substitution runs in the outbound direction only, and nothing masks what comes back. If the request traded the secret for a session token, as an OAuth client-credentials grant does, that token arrives in the sandbox unredacted. Perform such an exchange yourself and put the resulting token in the vault.